To keep a free tier affordable, a résumé-polishing site written in Go wants each agent job to stop near eighty cents. The developer's first idea is a background loop that tallies usage and kills expensive jobs.

A session budget in Claude Managed Agents (beta) replaces that loop. It is a spending cap set when the session is created, through the budget's `max_list_cost.amount`. The Go and C# SDKs call the field `MaxListCost.Amount`, and Java and PHP call it `maxListCost.amount`. The value is a string containing a whole number of US cents. Eighty cents is `"80"`, `"125"` means $1.25 USD, and `"500"` means $5.

Spend is measured at public list prices. The cap is also not an exact ceiling: requests already in progress can complete and their tool calls still run, so a job can finish somewhat above `"80"`.